Everything worked on a laptop, but once the board-game rules assistant was deployed behind the company's outbound proxy, its helper-agent panel went blank. The logs show a 404 for a URL that is character-for-character the one that succeeded locally. It turns out that the proxy forwards only an approved list of headers.

In Claude Managed Agents, a multiagent session has several session threads, each with its own event stream at `GET /v1/sessions/{session_id}/threads/{thread_id}/stream`. The thread endpoints are gated behind the beta. A request that carries no managed-agents beta header at all is answered as if the endpoint did not exist, so the response is a 404.

The fix is to let the beta header `managed-agents-2026-04-01` pass through the proxy. If the 404 continues after that, the remaining causes are a wrong path or a wrong ID in the URL.